Priya manages marketing at a small firm and has two requests for her developer. Salespeople should have a company-branded bar on their own video, and the quarterly panel should use a custom arrangement of speakers. She asks whether one approach covers both.

The camera mode example in the partner-built Zoom plugin for Claude assigns these to different modes of the Zoom Apps Layers API. It gives personal overlays and branding as the use case for camera mode, which affects only the user's own camera feed. It gives custom layouts as the use case for immersive mode, which controls the entire meeting view. The branded bar therefore goes in camera mode and the panel in immersive mode. The example paints such a bar on a 1280 by 720 canvas whose 2D context is `ctx`:

```javascript
ctx.fillStyle = 'rgba(0, 0, 0, 0.7)';
ctx.fillRect(0, 660, 1280, 60);
```